**My PHP worker occasionally fails to reach the Claude API, and I want to know the root cause. How do I dig it out of the SDK's exception?**

Call `getPrevious()` on the `Anthropic\Core\Exceptions\APIConnectionException` that you caught. In the Anthropic PHP SDK, this is how you see why a connection failed or timed out. The method returns the underlying exception, or `null` if there isn't one, so handle the empty case:

```php
use Anthropic\Core\Exceptions\APIConnectionException;
use Anthropic\Messages\Model;

try {
    $message = $client->messages->create(
        maxTokens: 1024,
        messages: [['role' => 'user', 'content' => 'Hello, Claude']],
        model: Model::CLAUDE_OPUS_5_6,
    );
} catch (APIConnectionException $e) {
    $cause = $e->getPrevious(); // the underlying exception, or null
}
```